**My Go request to Claude contains a `0` for a field I never touched. Doesn't the SDK drop zero values?**

It depends on the field's struct tag. For request fields, the Anthropic Go SDK follows the `omitzero` semantics introduced in the `encoding/json` package of Go 1.24+, and not every field carries that tag. A required primitive, such as an `int64` or a `string`, is tagged `api:"required"` with no `omitzero`. A required `time.Time` is treated the same way. Because nothing tells the encoder to skip these fields, their zero value goes into the request body or query. A required integer that you leave alone is therefore serialized as `0`, which is most likely what you are seeing.